**Turning a request into something extractable**

Before variables can be pulled out of clinical notes in structured form, a user's request has to become an exact specification of what to look for. Anthropic's answer is a compact schema object in which a description is enough for most fields. Producing that object is the job of Step 1 of clinical-note-extract, a skill in the healthcare plugin of the anthropics/healthcare repository on GitHub, and Step 2 of the skill runs against the result.